# Worked example: retiring a Claude Code plugin and its marketplace

A developer installed the plugin `formatter` from a marketplace called `your-marketplace`, at project scope only. The plugin ships an MCP bundle. She now removes both from her shell with the `claude plugin` commands.

Her first attempt leaves out the scope:

```bash
claude plugin rm formatter@your-marketplace
```

`rm` is an alias for `uninstall`, and the scope defaults to `user`, where the plugin was never installed. The command prints a line beginning `Failed to uninstall plugin "formatter@your-marketplace":` and exits with code `1`. She names the right scope and runs it again:

```bash
claude plugin rm formatter@your-marketplace --scope project
```

This run succeeds. It removed the only installation, so Claude Code deletes the plugin's options, secrets and data directory. Deleting the options and secrets also clears the files that Claude Code v2.1.326 or later extracted from the plugin's MCP bundle into `~/.claude/plugins/mcpb/`. Had another plugin been using an identical bundle, those files would have stayed. She doesn't need to remove by hand any extracted files she still finds in that folder, because they are cleaned up automatically after no session has used them for the `cleanupPeriodDays` period.

Last, she removes the marketplace and asks for a JSON result:

```bash
claude plugin marketplace remove your-marketplace --json
```

The last line of stdout confirms it:

```json
{"command":"marketplace-remove","outcome":"ok","marketplace":"your-marketplace","message":"Successfully removed marketplace: your-marketplace"}
```

Here `command` identifies the subcommand, `outcome` is `ok`, and `marketplace` names what was removed.